The full test results for an aquarium-care chat on the Claude API are back, and the developer highlights the top row, ready to discard everything else before trying further speed tweaks.

A model x effort x thinking sweep can carry more than one configuration forward after the full eval. The first is the best within the cost limit, the most the user accepts paying per task. The second is the best at no more than today's cost, where that is a different configuration. Any configuration tied with either of those also continues, a tie meaning that the chosen test for a difference in seconds can't separate them.

So if the aquarium chat's top row costs more than the current setup, the best option at today's cost stays beside it, along with any ties.